**Why does Claude Code sometimes stop completely when I hit No, and other times keep going?**

The difference is whether you attached a comment, which you do on most permission prompts by pressing `Tab` on Yes or No. Selecting **No** without a comment on a prompt from the main conversation stops the turn. Selecting **No** with a comment sends your text to Claude as the reason for the denial, and Claude continues working. So to reject one action without ending the turn, add a short reason. A comment on **Yes** arrives at a different moment: Claude Code runs the action first and delivers your comment to Claude after the result, so the note can't alter that action.